Adding USDC bridging to an app, whether the code runs on a server or in a browser, can be done with Circle App Kit or with standalone Bridge Kit and CCTP. A project of this kind may involve Solana or EVM browser wallets, a Circle Wallets adapter or a private-key adapter, and bridge events. The Circle Skills plugin in the Claude marketplace supports all of these through its bridge-stablecoin skill.